The compiler rejects a line in a gym's class-scheduling backend: a Go developer tried to compare a field of a Claude API response with `nil`, assuming that optional values arrive as pointers.

The Anthropic Go SDK doesn't model responses that way. Every field in a response struct is an ordinary value type, such as `string` or `int`, with no pointer or wrapper around it. Information about each property is kept separately, in a special field named `JSON` whose entries have the type `respjson.Field`. An illustrative struct shows the layout:

```go
type Animal struct {
	Name   string `json:"name" api:"nullable"`
	Owners int    `json:"owners"`
	JSON   struct {
		Name        respjson.Field
		Owners      respjson.Field
		ExtraFields map[string]respjson.Field
	} `json:"-"`
}
```

Given `var res Animal`, the developer reads `res.Name` directly as a string, and consults `res.JSON.Name` for metadata, such as whether a value arrived.